**`AudioRawData` accessors**

`AudioRawData` is the object that carries raw audio into callbacks in the Zoom plugin's Linux Video SDK example. Three methods read it: `GetBuffer()` gives a `char*` buffer, `GetBufferLen()` gives the length as an `unsigned int`, and `GetSampleRate()` gives the sample rate as an `unsigned int`. The example shows these calls commented out in `onMixedAudioRawDataReceived`, the callback for audio mixed from all participants.

```cpp
void BotDelegate::onMixedAudioRawDataReceived(AudioRawData* data_) {
    // Process mixed audio (all participants)
    // char* buffer = data_->GetBuffer();
    // unsigned int len = data_->GetBufferLen();
    // unsigned int sampleRate = data_->GetSampleRate();
}
```